# Questions and Answers: Claude's Multilingual Availability and Benchmarks

**Is multilingual support a beta on any cloud?**
No. It is stable on the Claude API and on each partner platform: Claude Platform on AWS, Amazon Bedrock, Amazon Bedrock (bedrock-runtime), Claude Models on Google Cloud (Anthropic managed), Claude Models on Google Cloud (Google managed) and Microsoft Foundry. Every model has it.

**How close to English do Claude Fable 5.2 and Claude Opus 5.6 come in other languages?**
Anthropic measures this on Global-MMLU, a 42-language extension of the MMLU test set, and reports each language as a percentage of the model's English score. Among the non-English languages reported, Claude Fable 5.2 tops out at 99.8% in Spanish and bottoms out at 98.5% in Yoruba. Claude Opus 5.6 reaches 99.6% in Spanish and 97.2% in Yoruba, its highest and lowest figures.

**Does 99.8% versus 99.6% show that Fable 5.2 beats Opus 5.6 in Spanish?**
It does not. The percentages are intended for comparing one language with another inside a single model. They are not a ranking of models, because each model is measured against its own English result.

**Fable 5.2 scores 99.6% in Korean and 99.4% in Hindi. Is it better at Korean?**
That cannot be concluded. A gap smaller than roughly 1 percentage point is within measurement noise.

**Which settings produced the scores?**
All of them come from runs using adaptive thinking with the effort level set to `max`.

**Were any questions dropped?**
Yes. Unanswered questions and questions blocked by safety classifiers are excluded. For any one score, the excluded share is at most 1.7 percent.